Claude Haiku 5.5 belongs to the current Claude lineup, with pricing that starts from $0.10 per million input tokens and $0.50 per million output tokens. It offers a 1M-token context window and up to 128K output tokens on the synchronous Messages API. Its thinking mode is adaptive, meaning that the model decides how much to think, steered by the `effort` parameter, which defaults to `medium` on the Claude API. The reliable knowledge cutoff is June 2026.